Marek asks Claude Code in the desktop app to render a batch of product videos. Claude waits on the call, and the **Background tasks** pane stays empty. He hasn't updated in a while.

The render should become an MCP task, a long job run by a Model Context Protocol (MCP) server itself. Local desktop app sessions and the VS Code extension need Claude Code v2.1.331 or later for that, so Marek checks his version. If it is older, he updates the app (in VS Code, the extension) and starts a new session. When even the latest update carries an earlier version, he uses a terminal session until an update brings v2.1.331 or later.

MCP tasks can also be missing in the first session after an update, so he should start another one. If the call still doesn't become a task after these checks, he switches to a terminal session.